`#D97757` shows up once in each of the two button samples that Anthropic provides for Claude Platform OAuth (beta, subject to change). To find it, look inside the link's inline SVG, which contains only one shape (attributes and path data abbreviated):

```html
<svg ...>
  <path fill="#D97757" d="..."/>
</svg>
```

Whether the words read "Sign in with Claude" or "Link your Claude organization", that hex value is the color of the Claude logo.